**We already run separate MCP servers for several tools. What's Unblocked's pitch for using theirs instead?**

Unblocked's claim, in its Claude marketplace listing, is that "One MCP server replaces a dozen." MCP is the protocol over which coding agents such as Claude Code connect to Unblocked. The reasoning that Unblocked offers concerns where context is prepared. It says context is ranked, compressed and assembled server-side, and that all three steps happen before anything reaches the agent. As a consequence, according to Unblocked, the agent reasons over higher-quality input. Both the figure of a dozen and the improvement in input quality are Unblocked's own statements about its product.